**First-eval range: fifteen to a hundred cases**

The first-eval range is the recommended number of input cases for the initial eval of a Claude-powered application: somewhere between fifteen and a hundred. An eval here means a set of input examples, a way to run the app on each one, and a way to grade each output. The range is a starting point, since more cases can be added later. One caveat applies: an eval that will be used for hill-climbing (iterative improvement) also has to be sized against the change it is supposed to detect.